**Tool runner: the cycle it performs and the chores it absorbs**

The tool runner is a beta-namespace helper in the Claude SDKs (`client.beta.messages.tool_runner()` in Python) that drives an agent's tool-use cycle. It calls the Claude API, inspects `stop_reason`, executes the tools Claude requested, appends their results to the conversation, and goes around again. Three supporting jobs also happen inside it: wrapping tool errors, formatting tool results, and managing the conversation history. An agent built this way contains no manual loop. Code that calls `client.messages.create` directly gets none of this and must implement every one of those steps.